Server-side capability checking is a SHOULD-level rule in SEP-2133, the Model Context Protocol (MCP) extensions proposal created 2025-01-21: a server inspects the client's capabilities before it offers features specific to an extension. The TypeScript pattern looks up `io.modelcontextprotocol/ui` in the client's `extensions` map and tests its `mimeTypes` list. A match leads to tools with UI features, and anything else leads to a text-only fallback.

```typescript
const hasUISupport = clientCapabilities?.extensions?.[
  "io.modelcontextprotocol/ui"
]?.mimeTypes?.includes("text/html;profile=mcp-app");

if (hasUISupport) {
  // Register tools with UI features
} else {
  // Register text-only fallback
}
```